**Q: So KPMG holds all its vendors to its AI safety expectations, not only Anthropic?**

Yes. Todd Lohr, KPMG US Vice Chair and Head of Client Technology & Innovation, told Anthropic in a November 23, 2026 interview that KPMG expects all its vendors to make four things central to working together: safety, security, safeguards around the use of AI, and alignment to the beliefs and programs of Trusted AI, KPMG's own framework. "We're not going to make a trade-off between AI capability and trust. We expect both," he said. Lohr reasoned that safeguards become more important as models grow more capable, and that strong guardrails give organizations the confidence to put powerful AI to work at scale.